A procurement analyst at a logistics firm has been asked to find out which security vendors can be bought alongside the company's existing AI spending, and one name on her list is unfamiliar. She wants to know what category it belongs to before she forwards it to the engineering director.

The product is Chainguard, which appears on Claude Marketplace under software supply chain security and carries the label "Powered by Claude." Software supply chain security means protecting the components, such as open source packages, that an organization builds its software from. Chainguard describes itself as "the trusted source for open source, built for engineers and AI agents." She records the category and the Claude label as listed, marks the "trusted source" phrase as Chainguard's own description of itself, and notes that the listing names both human engineers and AI agents as its intended users.